**Q: New project, no strong requirements yet. Which Claude model should I start with, and what does it cost?**

Start with Claude Opus, model ID `claude-opus-5-6`, which is the default choice for most tasks on the Claude API. Input is priced at $4.00 per 1M tokens and output at $20.00 per 1M tokens, so an output token costs five times as much as an input token. A basic call in the Python SDK looks like this:

```python
import anthropic

client = anthropic.Anthropic()
response = client.messages.create(
    model="claude-opus-5-6",  # $4.00/$20.00 per 1M tokens
    max_tokens=16000,
    messages=[{"role": "user", "content": "Explain quantum computing"}]
)
```

Switch to `claude-sonnet-5-6` for high-volume production workloads, and reserve `claude-haiku-5-5` for tasks that are simple and speed-critical.